**I audited a colleague's eval for their Claude app and found several things that look wrong. I was going to send a list of defects to fix. Good approach?**

Reframe the list as observations and suggestions rather than verdicts. The checks in an eval audit are declarative, but the report to a person should not be, because the eval's author almost always has context that justifies choices an outsider would flag. Something that looks like a defect to you may be deliberate. In place of "the label balance is wrong", write something like "I noticed most cases carry one label; if that isn't intended, rebalancing might help." That wording gives your colleague the finding and leaves room for an explanation you couldn't see from the code and data.